MCP (Model Context Protocol) support in Claude Code grew across several 1.0 releases. Version 1.0.18 added a detailed display of MCP server tools in `/mcp` and auto-reconnection for MCP SSE connections on disconnect. Version 1.0.44 supported `resource_link` tool results and displayed tool annotations and tool titles in the `/mcp` view. Version 1.0.48 added variable expansion for MCP server configuration, and 1.0.52 added support for MCP server instructions.